**Which models a rate-limit entry covers**

Two organizations may see different model names for the same group when they call List Organization Rate Limits (`GET /v1/organizations/rate_limits`) on the Claude API, because each is shown only the models it can access. The names include aliases. Entries for non-model groups, such as `batch` or `files`, carry `null` in place of a list, since their `group.type` isn't `model_group`. The field holding these names is `models`.